**The `values.create` call and the tag key ID it takes**

`values.create`, under `client.beta.organization.apps.project_tag_keys` in the Python SDK, puts a new value on a Claude Enterprise project tag key's list. Its first argument is the tag key's ID. Use this beta Admin API call when the tag key accepts only listed values and the one you need is absent. Everyone in the organization can see the value, so it must hold nothing sensitive.

```python
import anthropic

client = anthropic.Anthropic()

tag_value = client.beta.organization.apps.project_tag_keys.values.create(
    "tkey_011CApj74oBi3YEPAowfXi4W",
    value="CC-4410",
)

print(tag_value.value)
```